A fitness app's workout planner on GKE tries to swap its Google identity token for Claude API access and gets back a `401` with the message `Authentication failed`. The developer rereads the response for a clue and finds none.

This `authentication_error` response from a failed Workload Identity Federation (WIF) exchange is opaque. WIF is the Claude Platform feature that trades a workload's identity token at `POST /v1/oauth/token` for a short-lived access token, and the reason for a denial is shown in the Claude Console. The developer opens the authentication history page at `platform.claude.com/keys/workload-identity?tab=history` and reads the deny reason there.

For Google Cloud workloads, a good first suspect is the token itself. The most common cause on the Google side is an absent `email` claim, which is included when the token is requested from the metadata server with `format=full`.